**How should an MCP server handle login tokens and API keys? I've done web auth before but want to know what's expected here.**

Anthropic's mcp-builder skill, found in the anthropics/skills repository, covers both in its best practices reference. For OAuth, use secure OAuth 2.1 with certificates from recognized authorities, validate access tokens before processing any request, and accept only tokens specifically intended for your server. For API keys, store them in environment variables and never in code, and validate them when the server starts up. When authentication fails, the server should provide a clear error message.